Three of the five building blocks for working with Claude can include code: Skills, which hold instructions, code and assets; subagents, which hold full agent logic; and the Model Context Protocol (MCP), which holds tool definitions. The other two cannot. They are prompts, made of natural language, and Projects, made of documents and context. Anthropic sets this out in the "Contains" and "Can include code" rows of the comparison table in its guide "Skills explained."